`skipApprovalsEnabled` arrived in Claude Desktop v20.3155.1 (2026-12-24) for third-party (3P) deployments and is off by default. Setting it to `true` lets people pick "Skip all approvals" for tasks. Claude then uses tools, edits files, and fetches web pages without asking, which can put organizational data at risk. Tools that the administrator blocked stay blocked, and tools set to `ask` still ask.